**Q: My Claude Code slash command runs shell commands. Is it fine to just allow `Bash(*)` and move on?**

The command-development skill in the plugin-dev plugin (anthropics/claude-plugins-official) advises against that default. Its first best practice for bash in slash commands is to limit scope: in `allowed-tools`, the frontmatter field that lists the tools a command uses, write `Bash(git:*)` rather than `Bash(*)`.

```markdown
---
description: Review code changes
allowed-tools: Read, Bash(git:*)
---
```

The skill gives three more rules. Keep commands safe by avoiding destructive operations. Handle errors by considering what happens when a command fails. Keep commands fast, because long-running commands slow the invocation of the slash command.